**We set `autoModeEnabled` to `false` on Bedrock Mantle, so Claude Desktop never asks the provider to review anything, correct?**

Not in Claude Desktop 19.39161.1 or later. A Claude tab session in **Manual** mode asks your inference provider to review Claude's shell commands and the sub-agents that Claude starts, even where `autoModeEnabled` is `false`. This covers a scheduled task's runs and chats with advanced file analysis on. No Claude Desktop setting disables the review, and each request of such a session carries session details such as folder paths and a user name.

The exception is earlier models: the Claude 3 models (including 3.5 and 3.7), Claude Opus 4 and 4.1, and Claude Sonnet 4 and 4.5. On those, the main conversation doesn't ask for the review and sends no session details for it.